**One request for per-project spend in every child organization**

Seeing cost per project across child organizations doesn't require a request for each of them. As long as all the organizations being read have access to project tags, a single call with the parent organization's key does it; otherwise it ends in a `400` error. In Claude Platform's Usage and Cost Analytics API (beta header `analytics-usage-cost-2026-08-24`), the URL form for one row per project is `group_by[]=claude_project_id`. To narrow the report to named projects, use the filter `claude_project_ids`, written `claude_project_ids[]` in curl, `claudeProjectIds` in Java, `claudeProjectIDs` in PHP, `ClaudeProjectIds` in C# and `ClaudeProjectIDs` in Go.